In code review for a board-game rules assistant, one contributor defends a shortcut: the helper type he borrowed from the Anthropic C# SDK is marked `public`, it compiles, and so he counts it as supported. The reviewer cannot find it described anywhere.

Visibility is not a stability promise in this SDK. The `Anthropic` package generally follows SemVer, where breaking changes normally wait for a new major version, but it makes an exception for internals that are public only in a technical sense and are not intended or documented for external use. Those may change incompatibly in a minor release. The better test is whether the member is documented, for example in the C# API Reference, which covers every API method and parameter. `client.Messages.Create` and `MessageCreateParams` pass that test. The undocumented helper does not, so the reviewer asks for a rewrite on documented members.